**When the k12-lesson-plan-creation skill writes an English or science lesson, at what point does it query the Learning Commons Knowledge Graph, and will I see a list of what it found?**

The calls come before any drafting. In Anthropic's k12-teacher-skills repository, the reference file `learning-commons-kg.md` for the `k12-lesson-plan-creation` skill tells Claude to make the Knowledge Graph calls for English Language Arts (ELA) and Science lessons in sequence, ahead of the draft. Skipping them while the Knowledge Graph is connected is treated as a critical failure.

You should not expect a results summary. The file says the findings surface in chat only through the draft's one-line read-back of the standard.